Midway through a salon's holiday campaign, one of three draft designs for a post comes back with an error, and the stylist who owns the business wonders what happens to it.

The canva-creator skill, in Anthropic's small-business plugin, handles errors design by design. A candidate counts as successful only when its autofill job (Canva filling a template through the API) meets both conditions:

```
GET /autofills/{job_id}
status == "success" and result.design.id is present
```

If the error is `JOB_FAILED`, Claude reads `job.error.message`, fixes the field values or asset IDs, and retries once. If it is `RATE_LIMIT_EXCEEDED` and this is the first such hit in the session, Claude waits 60 seconds and retries that one candidate once, which handles transient spikes. A second rate-limit hit is treated differently and stops generation.